A developer at a travel-insurance quoting service wants her bucket alert to show the cause of the failure and the teams affected. The message from Anthropic holds less than she expected.

Customer-owned storage events from organization webhooks (beta, Claude API) look like this:

```json
{
  "type": "event",
  "id": "whe_2b7e9d4c1a6f8035e2d9b6c3a0f51e84",
  "created_at": "2026-12-02T06:41:19.305127Z",
  "data": {
    "type": "external_storage.failed",
    "id": "estrg_01SDCCSbTxrXDpWc1phhtcfK",
    "organization_id": "org_011CZkZBj9RsYd3wNcHvKq6t"
  }
}
```

`data.id` names the bucket and starts with `estrg_`. `data.type` is `external_storage.failed` or `external_storage.recovered`, and `data.organization_id` identifies the organization. The event gives no reason for the failure and lists no workspaces. To find affected workspaces, she lists them with `include_default=true` and looks for the bucket's ID in the `external_storage_id` fields under `inference_data_privacy`.